**Q: Am I right that what I tell the commercial-legal setup interview gets used by the plugin's other skills too? And where is it saved?**

You're right. The cold-start-interview skill in the commercial-legal plugin (from Anthropic's claude-for-legal repository) writes your answers into a living practice profile. That profile is the plugin config, and every other skill in the plugin reads it before doing anything. It is saved here:

```
~/.claude/plugins/config/claude-for-legal/commercial-legal/CLAUDE.md
```

The skill instructs Claude to create the parent directories as needed and to write the profile in the lawyer's own words where possible.